`anthropics/anthropic` is the source address of the Anthropic Terraform provider. Each module that uses the provider's resources or data sources has to declare it in that module's own `required_providers` block:

```hcl
source = "anthropics/anthropic"
```

A module that omits this line sends Terraform searching for `hashicorp/anthropic`, and `terraform init` fails.